**Q: System prompt for Claude Haiku 4.5 on claude.ai. Readable anywhere, or do I have to coax it out of the model?**

There is no need to extract it, because Anthropic publishes the text. The system prompt that Claude Haiku 4.5 uses on claude.ai and the Claude apps is in the release notes area of the Claude Platform documentation:

https://platform.claude.com/docs/en/release-notes/system-prompts/overview#claude-haiku-4-5

Keep the `#claude-haiku-4-5` anchor in the link, since it points to this model's entry. The stated scope of the prompt is claude.ai and the Claude apps. If you were after safety evaluations and deployment decisions for Claude Haiku 4.5, those are in a different document, the system card, at https://www.anthropic.com/claude-haiku-4-5-system-card.